To process student data with generative AI while maintaining privacy compliance, the K-12 education company Panorama offers a tool built for that purpose. Claude powers it, as one of several AI capabilities on Panorama's educational platform, according to Anthropic's customer case study on the company. The name of this purpose-built platform is Solara.